**Q: I coordinate professional development for our district and want to see the outline before recommending it. How is "AI Fluency for pK–12 educators" organized?**

This Claude Academy course has four parts:

1. "Introduction and AI Fluency framework" (3 lessons) defines AI Fluency and introduces the 4D Framework: Delegation, Description, Discernment and Diligence.
2. "How AI works" (1 lesson) builds a mental model of what today's AI can and can't do reliably.
3. "Using AI responsibly" (3 lessons) practices context-rich prompting, critical evaluation and responsible data handling.
4. "Putting it all together" (1 lesson) applies all four dimensions to a real task from the learner's own work.

The whole course takes about 3 hours.